**Q: The per-user report says `"amount": "41280.000000"` with currency USD. Did one person really spend $41,280?**

They spent $412.80. In the JSON from the legacy Claude Enterprise endpoint `GET /v1/organizations/analytics/user_cost_report`, `amount` and `list_amount` are expressed in fractional cents, not dollars, and they arrive as decimal strings rather than JSON numbers.

```json
{
  "amount": "41280.000000",
  "list_amount": "51600.000000",
  "currency": "USD"
}
```

`amount` is the cost after discounts and before credits. `list_amount` is the list price before discounts, which is $516.00 in this row. Parse each string into a decimal and divide by 100 to get dollars. The `currency` field is currently always `"USD"`.